**Briefing for a team lead planning oncall-kit setup**

Anthropic's oncall-kit includes a skill, `oncall-setup`, that instructs Claude to bootstrap on-call support. It is triggered by requests such as "set up on-call", "bootstrap the on-call kit" or "onboard this channel", or by a fresh install of the oncall-kit plugin.

**Pace.** Setup has five gated phases, and Claude is limited to one phase per turn. Nothing is to be activated before sign-off in Phase 4.

**Time.** The skill's estimates are:
- Phase 0, Discover: ~10 min.
- Phase 1, Mine: ~30–60 min of Claude's work and ~20 min of your review.
- Phase 2, Interview: ~15 min of questions.
- Phase 3, Validate: ~30 min.
- Phase 4, Install: ~15 min of you pasting routines.

**What you will see.** The first text of every phase, ahead of any tool call, should be a four-line briefing covering what happens, the time needed, what changes and what you will be asked at the end. Claude then does the work, hands over the output and stops at the gate.

**Access to arrange.** Phases 0–3 can run in the Slack channel or in a local Claude Code session in the repo. Phase 4 works only from the channel. Before then, `@Claude` must be invited to the on-call channel and each alert channel to watch, and a Claude org Owner must add the repo to the channel's access bundle. `TAG-SETUP.md` shows which tasks need the Owner and supplies a paste-ready request.

**Questions to expect.** While proposing the routing tree for `ONCALL.md`, Claude crosses CODEOWNERS or module ownership with actual responders per failure class and brings any mismatch to the Interview. If one person handled most incidents across classes, expect a bus-factor finding phrased as a team resilience question, with the routing decision left to you.